`{"type": "self"}` is a roster entry for Claude Managed Agents (beta) multiagent sessions. Placed in the coordinator's `subagents.predefined_agents` list, it lets the coordinator, the agent that delegates work, spawn a copy of itself. It can sit beside the IDs of specialist agents. An engineering lead can use such a copy to own one independent code change. The Python entry below belongs in a `multiagent_20261001` config, with `reviewer` and `test_writer` created earlier.

```python
"subagents": {"type": "enabled",
              "predefined_agents": [reviewer.id, test_writer.id, {"type": "self"}],
              "inline_agents": {"type": "disabled"}}
```